**A fresh analyzer subagent each round**

The analyzer subagent reads train-split transcripts and proposes a change while hill-climbing a Claude-powered app against a fixed eval. It is spawned fresh, through the Claude Code Task tool, for each round that needs analysis rather than being reused. This keeps the outer session, the main session that applies changes and launches eval runs, from accumulating transcript content in its own context.